**Q: I assumed I could list all our MCP servers on my Bedrock agent now and hook them up to tools later. The create request was rejected. What did I get wrong?**

A Claude Managed Agents agent on Amazon Bedrock can't carry unused servers. In the beta Create Agent endpoint (`POST /anthropic/v1/agents`), every server in `mcp_servers` must be referenced by an `mcp_toolset` entry in `tools`, which is the configuration for the tools that come from that MCP server. Unreferenced servers are rejected, so either add a toolset for each server or remove the ones that the agent doesn't use.

Two more rules apply to the array: it holds at most 20 servers, and each name must be unique within it. Null is treated as an empty array.